**I've run newsletters for years and mostly care about results. Am I right that the Poptin plugin for Claude has a skill just for looking at how campaigns performed?**

That's correct. In the Email Campaigns & Newsletters - Poptin plugin on the Claude marketplace, the skill named `analyze-poptin-email-campaigns` reviews the performance of Poptin email campaigns. It also inspects saved segments. Both jobs use the connected Poptin account, so the campaigns and segments it examines are the ones in that account. Creating, editing and sending campaigns are listed under the plugin's other skill, `manage-poptin-email-campaigns`.